A developer at a landscaping company drafts an internal FAQ that promises, "With our strict setting, an attachment never reaches Claude unless our server has seen it." The sentence overstates things.

The company uses Inference hooks, the Claude Enterprise feature that gets allow or deny verdicts from an AI security server; file checks are in beta. When the server is unreachable or verdicts time out, the **Mode** under **Failure handling** normally decides: **Block the request** refuses the file, and **Allow the request** lets it proceed.

There are exceptions in both directions. If Anthropic can't read whether the organization may use Inference hooks, a file proceeds unchecked under **Block the request**, and the organization's size limit doesn't apply. Some failures refuse a file under either setting, even when file checks are off. The FAQ should state both cases.